**Do square brackets get mangled in skill descriptions too?**

*I'm new to writing skills for Claude Code. A teammate told me angle brackets come out garbled in the description. If I use square ones, will the same thing happen?*

No, square brackets are safe. In a Claude Code skill's `description` or `when_to_use` field, `[branch]` displays just as typed. Your teammate is right about the other kind: `<` and `>` in those two fields are shown as `&lt;` and `&gt;`. Both fields live in the frontmatter, the YAML block that opens `SKILL.md`, so the fix is a small edit there:

```yaml
---
description: Deploy [branch] to staging
---
```

Replace any `<branch>` style placeholder in `when_to_use` the same way.